**Q: When uploading Zoom's Y, U and V buffers to an SDL2 texture, I pass the full frame width for all three, right?**

Only for Y. In the SDL2 renderer of the Zoom plugin's Video SDK Linux guide, `SDL_UpdateYUVTexture` receives the Y buffer with `width`, while the U and V buffers each go with `width / 2`. In YUV420, Y is the full-resolution luminance plane, and U and V are chrominance planes at 1/4 resolution. After the upload, three calls draw the frame: `SDL_RenderClear`, `SDL_RenderCopy` and `SDL_RenderPresent`.

```cpp
SDL_UpdateYUVTexture(texture_, nullptr,
                    (Uint8*)data->GetYBuffer(), width,
                    (Uint8*)data->GetUBuffer(), width / 2,
                    (Uint8*)data->GetVBuffer(), width / 2);

SDL_RenderClear(renderer_);
SDL_RenderCopy(renderer_, texture_, nullptr, nullptr);
SDL_RenderPresent(renderer_);
```

This code runs inside `onRawDataFrameReceived`, once per frame.